# Groups in a centrally managed Claude organization

A group is a collection of users who share the same roles. Under centralized management, a beta feature of Claude Enterprise plans, groups live at the parent organization, the level that represents the whole company. One group can therefore be given roles in any child organization, meaning any individual Claude organization under the parent. The roles themselves are assigned by child organization admins, each inside their own organization.

Groups come from two sources. Directory groups arrive through SCIM: on the Identity providers page of the console at admin.claude.com, open a configuration and select "Set up directory sync" to connect it through the setup portal. After that, "Resync now" pulls the latest changes, and the page lists the groups syncing from the directory. A synced group carries a SCIM badge, and the identity provider supplies both its name and its membership. Manual groups are created with "Add group", and opening one lets you rename it or add and remove members by name or email.

The Groups tab shows both kinds, each with its member count. It can be filtered by source and searched by name, and a group is deleted from its actions menu.

Two points affect who can reach a group. Group availability, the control for choosing which child organizations can see and use each group, isn't available yet, so every Enterprise child organization admin can see every group under the parent. API keys have a similar reach: the primary owner of a Claude Enterprise child organization can create a key with `read:org_audit` or group scopes for that organization, and the key still reaches all of the parent's groups.